# Decision Guide: Is Claude's Memory On for My Account?

Claude's memory carries what Claude knows about you between conversations, in chat and in Claude Cowork. Whether it starts on or off depends on your plan.

**Are you on Free, Pro, Max or Ultra?** Memory is on by default across web, desktop and mobile. Saving sensitive topics is a separate choice and is off by default. If you use iOS or Android, update to the latest version of the mobile app to get the most recent updates.

**Are you on Team or Enterprise?** Check when your organization was created.

- *Before October 31, 2026 (Pacific Time).* The arrangement in Anthropic's August 25, 2026 announcement still holds: admins control whether memory is available to the organization, and it is off for you until you turn it on. Anthropic's later update to that announcement left these organizations unchanged.
- *On or after October 31, 2026 (Pacific Time).* Under the update, members of most such organizations have memory on by default.

**In a newer organization, did you turn memory off earlier using the same account?** Then it stays off, despite the new default.

**Has an owner turned memory off for your organization?** Owners can still do that in Organization settings.

**Where do you change your own choice?** Visit Settings > Memory, the place to turn memory on and to control what Claude remembers.